`x-api-key` and `Authorization` are the alternative credentials headers for a pause request to a self-hosted Claude Managed Agents server; send one or the other.

```bash
-H "x-api-key: $ANTHROPIC_API_KEY"
```

```bash
-H "Authorization: Bearer $ANTHROPIC_AUTH_TOKEN"
```

The first carries the server API key. Use it when the server has no single sign-on, which is the default, or when you can't obtain a token. The server's single sign-on settings can refuse the key. The second carries a single sign-on token belonging to an administrator or to the agent's creator, and it replaces the key header.